The single narrow path that still wins a negotiation, together with the deliberate sacrifice that path requires, is what one Claude marketplace plugin says its review will state. Its listing calls this a plain-verdict review, and a user triggers it by asking to have the Tactician take a look. The plugin making this claim is What If the Tactician Built This, from Lex from SigmaStudioz.